**New to Claude Code here. I pasted a stack trace and it turned into `[Pasted text #1 +120 lines]`. Did my text get cut off?**

Your text is all there. That bracketed label is a placeholder that Claude Code shows in place of a long paste so the input box stays usable. It appears when a paste crosses either of two limits: more than 800 characters, or more than three lines. When you submit, Claude Code sends the full content behind the placeholder.

One caution for the VS Code integrated terminal: it can drop characters from very large pastes before Claude Code receives them, so save big inputs to a file there and ask Claude to read it.